For a ski resort's snow-report site, a developer is writing an upgrade history of the component that lets Claude correct page files. He guesses each release date from the digits in the version string, and a colleague says one row is wrong.

The component uses Claude Platform's text editor tool, through which Claude views, creates and edits files. Its change log holds four versions, oldest first:

| Version | Change log date |
| --- | --- |
| `text_editor_20241022` | October 22, 2024 |
| `text_editor_20250124` | March 13, 2025 |
| `text_editor_20250429` | April 29, 2025 |
| `text_editor_20250728` | July 28, 2025 |

The wrong row is the second one: `text_editor_20250124` was logged on March 13, 2025, so its digits do not match its entry date. The other three identifiers match their dates. The most recent entry is `text_editor_20250728`, which added the optional `max_characters` parameter.